Async tools on the Claude API let an application reply to a tool call before the tool has finished. They are optional and intended for a slow user-defined tool, meaning one whose schema and code belong to the developer. The application answers with a `tool_result` block while the tool is still running and sends the tool's output later. Using them requires changes to the canonical loop that repeats while `stop_reason == "tool_use"`.